Telling a lawyer that a citation is fine without having been able to read the cited text is a false positive, and it is treated as worse than admitting the citation went unchecked. For that reason, when the text behind a cite cannot be obtained, the required report is "could not check," and the word "confirmed" is off limits. Claude receives this instruction from the brief-section-drafter skill in the claude-for-legal repository that Anthropic publishes on GitHub.